**Is there any platform gap for Claude Opus 4.7 with thinking off? Someone told me Bedrock doesn't have it.**

Bedrock does have it, in both forms: Claude Opus 4.7 can turn off thinking through the Messages API on Amazon Bedrock and on Amazon Bedrock (bedrock-runtime). It can also do so on the Claude API, Claude Platform on AWS, Claude Models on Google Cloud (Anthropic managed and Google managed) and Microsoft Foundry (hosted on Anthropic). The single gap is Microsoft Foundry (hosted on Azure), where Opus 4.7 is not listed for this feature. The Opus models listed there are Claude Opus 4.8 and Claude Opus 5, the latter taking `thinking.type` `"disabled"` only at `high` effort or lower.